**How many eval runs before Claude API latency numbers count as solid?**

Three full passes over the eval for each chosen result and for the baseline (your current setup), when you run a measured latency-optimization search. The final re-run is one of the three. The passes in which you remove each kept change once also count, for every configuration they run, so you may need fewer extra passes than you expect. A chosen result with fewer than three full passes is reported as provisional. Other configurations, meaning the other model, effort and thinking combinations you tried, can stay at one pass as long as they are marked indicative.